**Q: Why would there be a 10 GiB volume left behind for every past run of my scheduled agent? Self-hosted Claude Managed Agents on Kubernetes.**

Each run of a scheduled deployment is a new session, and your server doesn't archive the sessions of finished runs. On Kubernetes, every one of those sessions keeps its volume, which is 10 GiB unless you change `sandbox.workspace.size`.

The total grows with the schedule's frequency. An hourly schedule makes 24 runs a day, so at 10 GiB each it adds 240 GiB daily, and that continues until you free the sessions' volumes.

You have two levers: set `sandbox.workspace.size` to change how much each session holds, and free the volumes of finished sessions to recover the space already taken.